**`CLAUDE_CODE_SKIP_MODEL_ACCESS_MEMORY`**

Setting `CLAUDE_CODE_SKIP_MODEL_ACCESS_MEMORY=1` stops Claude Code from remembering model refusals on Google Cloud's Agent Platform (formerly Vertex AI).

```bash
export CLAUDE_CODE_SKIP_MODEL_ACCESS_MEMORY=1
```

Without it, when the startup model checks find a model that your project can't invoke, Claude Code can keep that refusal on the machine for up to a day. After an administrator re-enables a current default model, you regain it by starting Claude Code ten minutes or more after the most recent check.